Re-running `ant auth login` is the first step when a profile of the Anthropic CLI that used to work begins to fail authentication against the Claude API. The refresh tokens issued by that interactive login eventually hard-expire, and using them does not push the expiry later. Sign in again before debugging anything else; for a named profile, include its name:

```sh
ant auth login --profile <name>
```